A clinician-scientist working with very small cell numbers gets discouraging results: little signal in peaks, few peaks overall and many duplicate reads. The bio-research plugin's nf-core/atacseq 2.1.2 reference (anthropics/knowledge-work-plugins) has troubleshooting advice for each symptom.

For low FRiP (fraction of reads in peaks), it says to check library complexity in `plotFingerprint/`, which sits under `deeptools/` in the results. Low FRiP may indicate over-transposition.

For few peaks, it offers two options: lower the threshold with `--macs_qvalue 0.1`, or use `--narrow_peak false` for broader peaks.

For high duplicates, the reference says that they are normal for low-input samples and that the pipeline removes them by default. Her duplicate rate therefore fits her low-input material, and she turns to the fingerprint plots and the two peak options.